A Skill script that downloads a file from the internet, or installs a library partway through a task, will not work on the Claude API. Agent Skills (bundles of instructions and code that extend Claude) execute there with networking unavailable, and packages cannot be added at runtime. Both limits are properties of the sandboxed container provided by the code execution tool.